**Can I copy our Google Cloud list of refusal-capable Claude models over to Microsoft Foundry?**

Yes, if the deployment is Microsoft Foundry (hosted on Anthropic). Classifier refusals, the responses with `stop_reason` set to `refusal` that follow when a safety check declines a request, are available there through the Messages API for the same twelve models as on Claude Models on Google Cloud:

- Claude Fable 5.2, Claude Fable 5.1 and Claude Fable 5
- Claude Mythos 5.2, Claude Mythos 5.1 and Claude Mythos 5
- Claude Opus 5.6, Claude Opus 5.5 and Claude Opus 5
- Claude Sonnet 5.6 and Claude Sonnet 5.5
- Claude Haiku 5.5

Don't reuse it for Microsoft Foundry (hosted on Azure), which lists only five models.